Chapter by chapter, a translation tool works through a 400-page equipment manual, yet Claude can tell the user nothing until the last page is done. The developer built on Anthropic's sample Python loop for async tools on the Claude Messages API, where the slow call is answered with `status: "running"` and finished by a later `tool_result` block.

What she wants is a progress update: a result that carries new output while the call stays running. The sample leaves these out. Its function `take_finished`, the code that waits for and collects results, handles only calls that finish, so a completed chapter goes unnoticed. She extends `take_finished` to handle new output from running calls too and to collect that output. This is the first of two changes. The function `add_results`, which places results in `messages`, also has to change before updates work correctly.